nf-core/atacseq 2.1.2 has four key outputs, per the bio-research plugin's reference in anthropics/knowledge-work-plugins. The `*.mLb.mkD.sorted.bam` files in `bwa/mergedLibrary/` are filtered, deduplicated alignments ready for analysis. The `*.bigWig` files in `bwa/mergedLibrary/bigwig/` are coverage tracks for genome browsers. The `*.narrowPeak` files in `macs2/narrowPeak/` are MACS2 peak calls in BED format. Finally, `consensus_peaks.bed` in `macs2/narrowPeak/consensus/` holds the peaks merged across replicates.